**Affirmative defenses in the claim-chart element templates**

The claim-chart skill's element templates, in Anthropic's claude-for-legal repository, include a selected group of affirmative defenses alongside causes of action. They state that each defense has its own elements, which the party raising the defense generally must prove. The direction for charting them reads: "Map them the same way as causes of action — elements, evidence, gap list."